A support team lead wants a tool that opens one particular call from the company's Zoom Phone records and shows what happened on it. The engineer building it asks which permission to request.

The granular OAuth scopes reference in the partner-built Zoom plugin (anthropics/knowledge-work-plugins) lists the same pair of scopes for four Zoom Phone endpoints: Get call log details, Get call history, Get call history detail and Get call element. Each of them uses one of these:

```
phone:read:call_log:admin
phone:read:call_log:master
```

A granular scope is the permission string paired with an API endpoint. For these four endpoints, every listed string carries an `:admin` or `:master` suffix, and the plain `phone:read:call_log` form does not appear. The engineer therefore picks one of the two suffixed scopes, and that one choice is listed for all four calls.